**One of our MCP tools prints the request headers when it fails. We send it a vault credential plus the agent token from self-hosted Claude Managed Agents, so both get masked in that output, correct?**

Only one does. When an MCP server simply echoes the agent identity token, the self-hosted Managed Agents server replaces it with `[agent token removed]`. Vault secrets get no such treatment: a secret stored in a vault isn't removed from a tool result, even for a plain echo.

With `agent_token_header` on the entry, your tool's error output could therefore show the marker for the `Agent-Identity-Token` value and the real vault credential from `Authorization`. The model reads tool results, as can anyone able to read the session's events, so stop the tool from printing that header.